Adaptive thinking runs on every Claude Opus 5.5 request, and it can't be turned off. In this mode the model decides how much to think. The developer's influence comes through the effort parameter, which controls thinking depth. On the Claude API, the default effort for Claude Opus 5.5 is `medium`, so that value applies to a request that leaves the parameter unset.